**Changing only some privacy settings on a Workspace**

A caller may want to alter whether Anthropic's human review applies to a Workspace while keeping the destinations of its retained inference data and transcript copies as they are, or the reverse. The beta Workspaces API on the Claude platform handles this through omission, since a left-out member keeps its current setting. Sending null for a member is not allowed. The object with this behavior is `BetaInferenceDataPrivacyUpdateParam`.